A Claude Code hook script that needs to know which session it belongs to, or which directory was current when it was triggered, can rely on two fields that every event's JSON input carries: `session_id` for the session's unique ID and `cwd` for the directory. Other details depend on the event. The text of a submitted prompt arrives as `prompt` on `UserPromptSubmit`. How a session began (`startup`, `resume`, `clear`, `compact`, or `fork`) arrives as `source` on `SessionStart`.